**Q: KPMG apparently previewed Anthropic's enterprise safeguards program. What caught their attention most?**

Data retention. KPMG had an early look at Enterprise Frontier Safeguards, Anthropic's offering for detecting sophisticated AI misuse. Todd Lohr, KPMG US Vice Chair and Head of Client Technology & Innovation, said in a November 23, 2026 interview that what stood out was how KPMG will be able to keep data within its organization and still have access to frontier models. He called that critically important because KPMG is "the trustee of our clients' data in some of the most sensitive, regulated environments." The firm wants the benefit of combining that data with AI, Lohr said, but at all times in view of how clients want their data used and what KPMG can use it for.